**Internal use** and **Customer use** are the two answers to the account-use question in Anthropic's Verification Portal, the site where an organization links its cloud accounts. The portal can present this question while you link an AWS account or a Google Cloud project. It comes after you grant verification access in your cloud and before you click **Verify**. Your selection tells Anthropic what the account is used for.